**I'm writing the kickoff message for a scheduled deployment on Claude Managed Agents. Any gotchas if I mention dates in it?**

Use relative dates and never literal ones. That is the rule in the CLAUDE.md of Anthropic's launch-your-agent repository, and the reason it gives is that a scheduled deployment's `initial_events` are replayed verbatim. The kickoff text you write is therefore sent again word for word, so a calendar date typed into it stays fixed on later runs. Wording such as "yesterday" or "the past week" is relative and fits the rule, while a specific day, month and year does not.